**Do output limits reset as a script keeps going?**

*My thinking: if a script in Claude Managed Agents prints in small batches, each batch stays under the limit. Async tools are on.*

Batching doesn't help, because the count is cumulative. With async tools in the Managed Agents beta (header `managed-agents-2026-04-01`), the limits on a script's output, and on the results that its calls return, are counted across the script's whole life. Many small batches add up against the same limit as one large batch.

Heavy output has a second effect. While the agent has a lot of unread output, the server can pause scripts. A verbose script that seems to freeze partway may have been paused for that reason.